**Scope hierarchies and MCP servers**

A scope hierarchy is an arrangement in which a broader OAuth scope implies narrower ones. The Model Context Protocol (MCP) authorization specification, version 2026-07-28, makes hierarchies part of the server's check: an MCP server MUST account for them when it decides whether an access token is sufficient for an operation. The requirement falls on protected MCP servers, which act as OAuth 2.1 resource servers and accept requests that carry access tokens.